A moving company's quote assistant connects its crew-calendar MCP server once a customer names a date. The developer would like follow-up turns to skip asking that server for its tools again, but the code rebuilds each assistant turn from its text and drops the beta flags after the first call.

Both habits need to change. After an MCP connector server is added mid-conversation (a Claude API beta), the response includes an `mcp_tool_listing` block holding the fetched tool list. The API uses that list on later turns, rather than querying the server, when the assistant message returns unchanged and both headers are still sent: `inline-tools-2026-09-15` and the single `mcp-client` header. In Python:

```python
messages.append({"role": "assistant", "content": response.content})
# every later request:
betas = ["inline-tools-2026-09-15", "mcp-client-2026-09-15"]
```

A developer who wants to set that list directly can pin the MCP server's tool list.